**Which activity draws on a Claude plan's limits**

Asking Claude for a one-line answer and handing it a multi-step task that ends in an editable file both draw on the plan's allowance. No type of request is exempt: everything a person does with Claude counts toward their plan's usage limits. This is the rule in the unified Claude experience, the arrangement in which chat and Claude Cowork share one conversation. Pro, Max, and Ultra plans offer it, and Team and Enterprise organizations get it when the **Chat and Cowork unified** setting is on.